**I've built up about a dozen chat projects in Claude. Can I pull them all into Cowork in one go?**

No, bulk upload isn't supported, so you import them one at a time. When you create a classic project in Claude Cowork, select "Import from project." A "Search projects in Chat…" field appears. Clicking into it shows a drop-down of your recent projects, and you can also use it to search all your projects.

Pick one chat project, name the new Cowork project, and choose where to save it on your computer. Clicking "Create" transfers the chat project's files and instructions and creates the new Cowork project. Repeat these steps for each of your other projects.